**I supervise a clinic and I'm weighing the supervision options. What actually changes for a student's draft under each one?**

In Anthropic's claude-for-legal repository, the `/legal-clinic:draft` skill routes a draft according to the supervision style set in the clinic's CLAUDE.md, and there are three styles. With a formal queue, the draft goes into the queue and the student sees "queued for [Professor]". With configurable flags, a document type that is a flag trigger, as court filings usually are, gets "CHECK WITH [PROFESSOR] BEFORE FILING" in the output. Lighter-touch supervision applies the standard safeguard label and adds no further gate, though court filings still come to the professor before filing under the clinic's existing supervision structure.